An astronomy club's observing helper draws on two remote tool servers. The star catalogue is open to anyone, while the telescope-booking server expects a token. The developer wonders how to describe each one and whether the open server needs a dummy credential.

With the Claude API's MCP connector (beta flag `mcp-client-2025-11-20`, used on `client.beta.messages.create(...)`), Anthropic connects to remote MCP servers for you. Each connection is one object in the `mcp_servers` array, with `type` set to `"url"`, the server's `url`, a `name` and an `authorization_token`. The token is optional, so the catalogue's entry simply omits it:

```json
[
  {"type": "url", "url": "https://example/stars", "name": "star-catalogue"},
  {"type": "url", "url": "https://example/booking", "name": "scope-booking",
   "authorization_token": "<token>"}
]
```

Each `name` must then be referenced by exactly one `mcp_toolset` entry in `tools`, through `mcp_server_name`.